A channel summary, a digest, a draft announcement and a draft standup are all things that Claude Cowork users can get from one marketplace plugin. The same plugin surfaces discussions in the workspace, and it handles composing and editing messages that are to be sent to Slack. Together these are among the key capabilities listed for the Slack plugin on claude.com.